**Q: Am I right that the advisor, subagent and workflow settings in `anthropic_beta_agents` are nested on/off blocks and not plain booleans?**

Yes. In the Anthropic Terraform provider's `anthropic_beta_agents` data source, `advisor`, `subagents` and `workflows` under `items.multiagent.multiagent_20261001` all have the type Attributes, and each contains the same pair of read-only nested attributes: `disabled` and `enabled`. The three `disabled` schemas list no attributes of their own, so there is nothing further to read inside them. The detail sits on the `enabled` side. For `advisor`, that is `model`, the advisor model id. For `subagents` and `workflows`, it is `inline_agents`, concerning agents that are not saved, and `predefined_agents`, a list of saved agents each resolved to a specific version.